**Will Claude Mythos or Fable browse on Microsoft Foundry?**

*Our Foundry deployment is the kind hosted on Anthropic. Do we get fewer browser-capable models than direct API customers?*

You get the same ones. For the browser use tool (`browser_toolset_20260801`) through the Messages API, Microsoft Foundry (hosted on Anthropic) shares a model list with the Claude API and with both Claude Models on Google Cloud offerings, Anthropic managed and Google managed:

- Claude Fable 5.2, 5.1 and 5
- Claude Mythos 5.2, 5.1 and 5
- Claude Opus 5.6, 5.5, 5 and 4.8
- Claude Sonnet 5.6, 5.5 and 5
- Claude Haiku 5.5

Microsoft Foundry (hosted on Azure) is listed separately with its own, shorter set of models, so confirm which hosting you have.